**Troubleshooting guide: `anthropic_beta_organization_webhook`**

This resource of the Anthropic Terraform provider (`anthropics/anthropic`) manages an organization's webhook endpoint, an HTTPS URL that receives signed requests for events. Find the symptom, then follow the check.

**The API answers with a 404.** The resource works only with an organization-level credential. Check two things: whether Anthropic has enabled the feature for your organization, and whether the `org:admin` token is tied to a workspace other than the default one. Either condition produces the 404.

**The API no longer accepts a beta value.** The resource's `betas` list holds extra values for the `anthropic-beta` header. Correct the list, then run:

```shell
terraform apply -refresh=false
```

When `betas` is the only thing that changes, Terraform updates the resource in place.

**The endpoint is disabled and you want to know who disabled it.** Read the `disabled_reason` attribute, which is read-only. When Anthropic disabled the endpoint automatically, the attribute states the reason. It is an empty string in two cases: the endpoint is enabled, or a user disabled it. A disabled endpoint with an empty reason therefore points to a user's action.

**The receiver cannot verify requests after a replacement.** Replacing the resource creates a new endpoint, and that endpoint has its own new signing secret. Regenerate the secret with the API and store the returned value. The same step is needed each time a replacement happens.